**Checking my understanding: to archive a service account through the Claude API, I send a POST to an archive path under its ID rather than a DELETE. Correct?**

Yes. Archive Service Account in the Claude API is a `POST` request to the service account's path with `/archive` added at the end:

```
POST /v1/organizations/service_accounts/{service_account_id}/archive
```

The `{service_account_id}` segment identifies the service account being archived. Note the suffix, since a `POST` to the same path without `/archive` is the update operation instead.

Archiving requires an OAuth access token with the `org:admin` scope. That token can come from `ant auth login --scope org:admin` or from a workload identity federation rule, and Admin API keys are not accepted for this endpoint.